**Our IAM screen lists Claude Viewer, Claude User and Claude Admin. How do those names map to role IDs, and how do they relate?**

Those are the display names of the three predefined IAM roles in Claude Models on Google Cloud (Anthropic managed). You grant them on the project, and each one includes what the previous one allows:

- **Claude Viewer** is `roles/claude.viewer`. It is read-only, with every `get` and `list` permission on workspace resources.
- **Claude User** is `roles/claude.user`. It adds creating and changing workspace resources, including sending messages, counting tokens, and managing batches, files, skills and Claude Managed Agents resources.
- **Claude Admin** is `roles/claude.admin`. It adds the permissions checked on your Anthropic organization as a whole.